**Q: Nobody is around at night to approve part-number matches. So am I right that the overnight production report in Claude for Manufacturing leaves them pending instead of applying them?**

Yes. When the plan and the production output spell a part number differently, the daily-production-report skill normally shows the variance as provisional and asks a person for a yes on each normalization, meaning each mapping from one spelling to the other. An unattended run of this Claude for Manufacturing skill cannot ask. It carries the same provisional output-against-plan table that an attended run would show, and it lists the normalizations as "proposed, awaiting approval." Normalizations that were approved earlier are still used as they stand.